On a freshly set-up laptop, front-end developer Mei wants Claude Code to use the Playwright MCP server. It is a stdio server, meaning Claude Code launches it as a local program instead of calling a URL. The status says it didn't connect, and she can't tell what broke.

Running the configured command herself in the terminal exposes the underlying error:

```bash
npx -y @playwright/mcp@latest
```

Two outcomes are possible. If the command errors, the message names the missing piece, such as Node.js or a browser, and she knows what to install. If it starts and sits waiting for input, the server itself works. In that case she runs `claude mcp get <name>` and confirms that the command Claude Code has stored matches the one she just ran.